**What should I outright delete from my Messages API request bodies for Haiku 5.5?**

Two patterns have to go when you move to Claude Haiku 5.5.

The first is the sampling parameters. Remove `temperature`, `top_p` and `top_k`, all three, from every request.

The second is assistant prefill, meaning a `messages` array whose last entry is an assistant turn that the model is expected to continue. End `messages` with a user turn instead.

A cleaned-up request has no sampling fields and finishes on the user:

```json
{
  "model": "claude-haiku-5-5",
  "max_tokens": 16000,
  "messages": [{ "role": "user", "content": "Write a two-line product summary." }]
}
```

Both changes apply whether your current model is Claude Haiku 4.5, Claude Haiku 3.5 or Claude Haiku 3.